Ad insights on the Brightcove video platform are reachable from Claude through several dedicated tools. Key metrics correspond to `ad_insights_get_key_metrics`, the attention index to `ad_insights_get_attention_index`, the ad placement rate to `ad_insights_get_ad_placement_rate`, the impact chart to `ad_insights_get_impact_chart`, and milestones to `ad_insights_list_milestones`. For user accounts there is a separate tool, `accounts_list_user_accounts`. All six appear among the listed tools of the Brightcove MCP server in the Claude marketplace.